Whether you create Anthropic's seven IAM roles by hand depends on how you built the bucket for customer-owned storage on Amazon S3, a feature of Enterprise Frontier Safeguards (beta). Someone who made the bucket and KMS key with their own tooling still has the roles to create. Someone whose deploy or apply has finished already has all seven, because that run made them. This holds for both setup files from the Claude Console: the CloudFormation stack and the Terraform file.